Hana, a backend developer at a recruiting software company, has been handed a ticket: start tagging each client's requests to Claude with a per-client identifier. She already works in Claude Code and wants to know where to begin.

What the ticket describes is user profiles, the opaque IDs that a platform built on Claude assigns to its end customers and sends with every request made for them. Hana has two starting points. She can read Anthropic's user profiles guide, or she can run this command inside Claude Code:

```
/claude-api user-profiles
```

The command is meant to be run in the latest version of Claude Code, so she should check that her installation is current before typing it.